While tidying scripts inherited from a former teammate, Bongani finds this Claude Code line and wonders how it differs from the `--cloud` commands in newer scripts:

```bash
claude --remote "Fix the login bug"
```

It differs in name only. In Claude Code, `--remote` is a deprecated alias for `--cloud`. An alias is a second name for the same flag, and this one also covers the existing-session form of `--cloud`. Since the old name is deprecated, Bongani can rewrite the line with the current one:

```bash
claude --cloud "Fix the login bug"
```

He should take care with a search-and-replace. The similarly spelled `--remote-control` is a separate flag, which starts an interactive session that can also be controlled from claude.ai or the Claude app, and it should stay as written.